**One helper function for three Claude Tag write operations**

A developer can build setting changes with one shared helper, because setting up a Slack channel, updating a channel and updating a workspace all treat the payload by the same rules. What differs is whether the payload may be absent. Set Up Slack Channel works without it, while Update Slack Channel and Update Slack Workspace don't. In the Claude Tag API, a beta restricted to Claude Enterprise organizations, that payload is the `settings` object, written `Settings` in C# and Go.